A customer's purchasing agent receives a number for one part and asks the shop's estimator whether she can treat it as a committed price. The estimator checks how the line was handled.

Under the intake form contract of the claude-for-manufacturing plugin, each line item can carry a `geometry_path`. When it is `A`, no design step runs, so any price on that line is a ROM, never a firm quote, and the customer quote says so. If the line shows `A`, the agent's number is not a commitment.

Older forms need a different check. A version 5 form has no `geometry_path`. In that case `rfq-to-quote` classifies the line itself from `source_documents`, the list of files in the package, before the design step, and says that it did. The contract's version 7 example carries the value directly as `geometry_path: C2`.